Launch morning for a moving-cost estimator on the Claude API is planned to the minute. At 9:00 the record of Anthropic staff views gets switched on for the workspace, and at 9:05 the first customers arrive. The developer would like the record to include those first conversations and last month's pilot chats.

Access Transparency applies from the time it is enabled for an organization or workspace, but there might be a delay of up to 2 hours before content is covered. Leaving at least 2 hours between enablement and opening the doors allows for that delay.

The pilot chats are a different matter. Content already in the retention window at enablement might generate events when accessed, but Anthropic does not guarantee coverage for content written before enablement. The developer should treat the enablement date as the start of reliable coverage.